# Troubleshooting Intuit QuickBooks in Claude

These entries apply to the Intuit QuickBooks plugin, which lets Claude do bookkeeping work in a QuickBooks company.

## The plugin doesn't appear

Confirm that you are in the United States, where the plugin is available for all Claude plans on web and desktop. On a Team or Enterprise plan, ask whether an Owner or Primary Owner has added the plugin and the connector, because that has to happen first. Keep in mind that some features depend on your QuickBooks plan.

## You used QuickBooks with Claude before

People on the older QuickBooks connector need to add the plugin and sign in with their Intuit account. QuickBooks Labs users need to sign in again.

## Sign-in or connection fails

Make sure the Intuit account you are using is the one with access to your QuickBooks company. After that, disconnect QuickBooks in Claude and connect it again.

## Claude repeatedly asks you to reconnect

Disconnect QuickBooks, wait a moment, and then reconnect a single time.

## The figures seem wrong

Open QuickBooks and compare its numbers with the ones Claude gave. If the data is also wrong in QuickBooks, contact Intuit.

## Whom to contact

| Problem | Contact |
|---|---|
| Intuit sign-in | Intuit |
| QuickBooks subscription | Intuit |
| Data in QuickBooks | Intuit |
| Claude account | Claude support |
| Claude plan | Claude support |
| Installing the plugin | Claude support |

Intuit's help is at QuickBooks support, quickbooks.intuit.com/learn-support/en-us.